Research and diligence is one of the front-office seats, or firm functions, in Anthropic's guide "The AI investment firm". The guide's operating model gives Claude three pieces of this seat's routine work: reading filings, model updates and first drafts of notes. Three things remain with the research team: the thesis, conviction and management access.